The 128,000-token output cap runs on Anthropic's repository tasks recorded how long agent turns get. Turns exceeding 16,384 tokens made up 0.46% for Claude Fable 5.1, 0.56% for Claude Opus 5.5 and 1.7% for Claude Fable 5.2, which is 303 of 17,750. Beyond 64,000 tokens there were 2 of 14,331 Fable 5.1 turns and 7 Fable 5.2 turns. Opus 5.5 peaked at about 61,000 tokens, and a single Fable 5.1 turn reached 128,000. The Fable 5.2 counts include turns from attempts that were canceled and run again.